A weather alert service is moving its Claude calls to Claude Models on Google Cloud (Anthropic managed). Its servers may connect only to approved destinations, and the existing list holds Anthropic's inbound IP addresses, the ones a network connects to for the Claude API, Claude Console, and claude.ai. The team assumes the list will keep working, since Anthropic still ends up receiving the requests.

The list won't match the new API traffic. On Claude Models on Google Cloud (Anthropic managed), requests go to Google Cloud's gateway:

```text
claude.googleapis.com
```

The gateway then forwards them to Anthropic. Because the alert servers connect to Google Cloud's endpoint, Anthropic's inbound addresses (`160.79.104.0/23`, `153.61.224.0/22`, and `2607:6bc0::/48`) don't apply to these API requests. The destination the team's outgoing rules must permit is `claude.googleapis.com`.